**Claude already wrote me a pretty decent itinerary for a trip I'm taking. I assume that if I want to use the TravExp plugin I'd have to throw that away and start over, right?**

No, you can keep it. The TravExp plugin in the Claude marketplace offers two starting points. One is to begin a new trip plan from scratch. The other is to take any itinerary that Claude has generated and turn it into a TravExp experience, which the TravExp listing says happens instantly. Your existing plan fits the second route. Whichever way you start, the listing says you can then continue refining the trip on TravExp with one click.